Custom artifacts in Claude, interactive pages built from scratch for a request, combine saved entries, files and Claude itself in different ways. One example is a submission portal in which Claude checks each draft against your voice and writing standards. Another is a content tool where Claude transforms an update for different channels. A third supports decisions: you give Claude context, like your files, and see your options laid out side by side.